`SKILL.md`, the instruction file of a custom skill for Claude, should mention each of the skill's supporting files at the step where Claude is meant to use it. The mention tells Claude when to open the file. Each supporting file, whether it sits in `references/`, `assets/`, or `scripts/`, should also stay focused on one thing. A step that uses a report template could read:

```markdown
Fill in `assets/report-template.md`
```